Jus Mundi, the company behind the Claude marketplace listing Jus AI by Jus Mundi (Light Mode), calls itself "the only platform purpose-built for international arbitration". In the same listing it says the platform helps users find the right precedents faster and build stronger legal strategies. These descriptions are Jus Mundi's own claims about its product.